**Pointing a Managed Agents session at a branch or commit**

A GitHub repository attached to a session in the Claude Managed Agents beta is on its default branch unless the request says otherwise. To work from an exact commit, give its SHA with type `commit`; to work from another branch, give its `name` with type `branch`. Either object is the value of `checkout` on the `github_repository` resource.

```json
{
  "resources": [
    {
      "type": "github_repository",
      "url": "https://github.com/owner/repo",
      "authorization_token": "ghp_...",
      "checkout": { "type": "commit", "sha": "..." }
    }
  ]
}
```